**Can the Anthropic TypeScript client use my own fetch implementation, or is that a recent thing?**

It's one of the SDK's older features. Version 0.5.4 of the Anthropic TypeScript SDK, released on 2023-07-11, added client support for passing a custom `fetch` function. In other words, that release let you supply your own `fetch` function to the client. Among the July 2023 client additions it came first, ahead of the `signal` request option in 0.5.5 (2023-07-13) and the exported `ClientOptions` interface in 0.5.7 (2023-07-19). If you are setting a minimum SDK version for code that passes its own `fetch`, 0.5.4 is the release where that support began.